**Same keys, different storage across Claude Code delivery mechanisms**

An administrator who moves Claude Code managed policy from one delivery mechanism to another keeps the same policy keys and changes the place and format that hold them. In one mechanism, the policy is held off the developer's device, by Anthropic's servers or by the organization's gateway, while the machine has a local cache that Claude Code can apply when it starts. That mechanism is called server-managed settings.